# Converse or InvokeModel: choosing an API for Claude on Amazon Bedrock

Amazon Bedrock's `bedrock-runtime` endpoint exposes Claude through two APIs, Converse and InvokeModel. Several Claude features are tied to InvokeModel, so the features an application needs usually settle the choice.

**The application reads PDFs.** Either API works. PDF support is offered through Converse and through InvokeModel, so PDF input alone gives no reason to prefer one.

**The application sets its system instructions once.** Converse handles this case with its top-level `system` parameter.

**The application adds instructions partway through a conversation.** Choose InvokeModel. Mid-conversation system messages are available there on select models, and Claude Sonnet 5 is not among them. With an unsupported model, either migrate to one that has the feature or put the instructions in the top-level `system` field.

**The application operates a computer or a browser.** The computer use and browser use toolsets are offered through InvokeModel on select models. The two share one list of supported models, so a model that runs one runs the other. Enable a toolset by adding an entry to the `tools` array whose type is `computer_toolset_20260801` or `browser_toolset_20260801`.

**The application asks for a summary of its conversation.** Compaction on demand, a beta feature on supported models, has to be called through InvokeModel. Converse is not an option for it.

| Need | API to use |
|---|---|
| PDF input | Converse or InvokeModel |
| Mid-conversation system messages | InvokeModel, select models |
| Computer use and browser use toolsets | InvokeModel, select models |
| Compaction on demand (beta) | InvokeModel, supported models |